The default retry policy of the Anthropic TypeScript SDK allows up to two retries, so one call can make three attempts in all. It applies only to certain failures:

* connection errors
* timeouts
* 408 Request Timeout
* 409 Conflict
* 429 Too Many Requests
* 5xx server errors

A client created with `new Anthropic()` uses this policy for its Claude API requests without extra configuration.